**With 15,000 employees at Cox Communications, can anyone just build whatever AI project they like?**

Only within limits. Eric Pace, Head of AI at Cox Communications, told Anthropic in a Q&A published June 25, 2026 that Cox is "a company of 15,000 colleagues full of ideas," so it puts those ideas through a funnel. Employees have latitude to build, but they do it inside the construct that the company provides, where use cases can be gated. Pace gave this as his answer to the question of how Cox keeps its AI work from fragmenting into disconnected projects.